**Allowing OAuth traffic with the Helm egress policy on**

Adding a route is not sufficient for a Claude Enterprise MCP tunnel to reach an OAuth authorization server if the Helm chart's egress policy is enabled; the server must be allowed in the network policy as well. Take care when no servers are listed yet. A default rule permits every pod in the release's namespace, and it stops applying once a single entry exists, so your existing servers need entries of their own at the same time. The list is `networkPolicy.egress.mcpServers`, found at the top level of the chart values.